**Networking isn't my area, sorry. Before I bother our network admin about an MCP tunnel for Claude Enterprise, what should I tell her the containers have to be able to do?**

Tell her two things. The first is that the tunnel stack needs outbound connections. The stack is a few containers from Anthropic's published images that run in your network and link claude.ai to a private Model Context Protocol (MCP) server. Its tunnel client, `tunnel-client`, connects out to Anthropic with a connect token and stays connected, and Claude's requests arrive over that path.

The second is that a direct route isn't required. The stack can reach Anthropic through an HTTP forward proxy, so a network that sends outgoing traffic through one is supported.